**`client.beta.files.upload` for Managed Agents sessions**

`client.beta.files.upload` is the Files API call in the Anthropic Python SDK that turns a local file into something a Claude Managed Agents session can mount. Its `file` argument is a tuple of the file name, the file's bytes and a type such as `"text/x-python"`. The call returns a file object, and that object's `id` is what later gets mounted on the session, the single run in which the agent works.

```python
from pathlib import Path
from anthropic import Anthropic

client = Anthropic()
path = Path("example_data") / "iterate" / "calc.py"

calc_file = client.beta.files.upload(
    file=("calc.py", path.read_bytes(), "text/x-python")
)
print(calc_file.id)
```